**Question:** I request a Claude model by alias in my eval, and the response names something slightly different. Should my check reject that? And how often should I check?

**Answer:** If the difference is documented alias-to-snapshot resolution, accept it. That is the only permitted gap between the model you requested and the `model` value in the response. Anything else, for instance a provider fallback or a capacity reroute, should fail the attempt loudly.

On frequency: read `model` from the response on a smoke case first (one quick trial run) to see what comes back, then assert it on every call. Take the value from the response, never from your request. An attempt with a served-model mismatch belongs in the `errors.jsonl` sidecar, outside the scored results.